An overall verdict of `"ok"`, `"review"` or `"broken"` for a single eval task, returned as JSON with `task_id` and a `flagged`/`reason` pair per flag, comes from a model conservatively answering seven yes/no questions about the task prompt, reference answer and grader behaviour. The first two read:

```
- ambiguous: could two careful experts reasonably disagree on the correct answer?
- gold_suspect: does the reference answer look wrong, incomplete, or arguable?
```

The remaining flags are `answerable_from_memory`, `grader_too_strict`, `grader_too_lenient`, `trivially_cheatable` and `other`. This is the per-task auditor prompt template in the eval-audit-and-sweep skill of the `anthropics/cwc-workshops` repository.